**How many of Humach's support calls got automated with Claude?**

About 20%, according to the Claude customer case study on Humach. The customer experience provider reached that level because customers adopted AI-powered self-service options built on Claude in Amazon Bedrock. In its headline results, the same case study describes the outcome as a 20% increase in customer support call automation. That number is distinct from the other headline result for Humach, a 15-20% increase in operational efficiency.